**Q: Before burning an eval run, how do I estimate whether a fix to my Claude app is even worth trying?**

Compute its ceiling. A fix in eval hill-climbing (iteratively changing the app against a fixed eval) can gain at most the score currently lost by the cases showing the behavior it targets. Have the analyzer subagent, which reads the train-split transcripts and proposes the change, report two numbers: how many cases show the behavior, and how much of the target metric it costs across them.

Compare that cost with the noise floor, the variation in score between runs of unchanged code. If even a complete fix would land inside the floor, the analyzer should say so and propose no change, since keeping or reverting it would come down largely to chance.